Agent Battle is a 45-minute hands-on workshop demo on Claude Managed Agents, kept in Anthropic's GitHub repository anthropics/cwc-workshops. In it, an agent running in Anthropic's cloud drives a Minecraft bot on the participant's own machine over MCP. The workshop's event server lives in `agent-battle/event` and is a single process that supplies everything an event needs: the leaderboard, the admin panel, the API, a Minecraft-wiki MCP server and the relay that connects cloud agents to bots. The demo is not maintained, and it is not an official Minecraft event.